A prompt for a Claude for Financial Services Skill (research preview, waitlist access) works well when it names the skill and spells out the shape of the output, because the deliverable has to fit how the team reads it. An example for the comps analysis Skill, with a familiar company filled in: "Build a comps analysis for [company] with five public peers. Include valuation multiples and operating metrics for each peer, and a short write-up of the peer selection rationale. Please use the comps analysis skill."